Picture a PHP client whose loop exits just after a Claude Managed Agents tool call pauses for approval, so it never sees the rest of the agent's output. The likely cause is an exit condition that fires on any idle status. A session that needs something from the client also reports idle, and the stream must stay in use through that wait. The beta SDK's `session.status_idle` event signals this case with the stop reason type `requires_action`.

```php
if ($event->type === 'session.status_idle') {
    if ($event->stopReason->type === 'requires_action') {
        continue; // waiting on the client: keep streaming
    }
    break;
}
```